**Organizations list works, users list returns 403**

A Compliance Access Key can list organizations through the Claude Compliance API and still receive 403 Forbidden when it lists the users of one of them, because the two calls need different scopes. Users, user preferences (a beta endpoint limited to Claude Enterprise organizations), and group members are gated by `read:compliance_user_data`. The remaining directory endpoints and effective settings are gated by `read:compliance_org_data`. To walk the whole directory with one key, include both scopes when creating it.